**Names returned by Get Bundle Repositories**

Get Bundle Repositories, in the Claude Tag API (beta, Claude Enterprise organizations only), reports each entry of a Bundle's write access and read-only lists under the name that GitHub has at the time of the request. An entry therefore changes when its repository or its GitHub organization is renamed. For example, if the Bundle holds `acme/api` and that repository is renamed `acme/api-v1`, a later read returns `acme/api-v1`.